**I turned off Respond in all channels, so Claude Tag should be silent everywhere. Why is it still answering in one channel?**

That switch has an exception. Turning off **Respond in all channels**, at the top of the **Slack** page's **General** tab, stops Claude Tag in every channel except in workspaces and channels whose own switch is on. Check whether **Enable Claude Tag in this channel** is on for that channel or **Enable Claude Tag in this workspace** is on for its workspace, and turn it off.

Some organizations see **Respond in channels** on the **Slack** page instead. That one is a single on-or-off switch, and turning it off stops Claude in every channel of every connected workspace.